**How to manage an organization plugin and its versions with the Anthropic Python SDK**

These steps use the beta resource `client.beta.organization.plugins`. In the code, `client` is an SDK client, and the dictionaries unpacked with `**` stand for each call's request parameters.

1. Create the plugin with `create(**params)`, which sends POST /v1/organizations/plugins and returns a `BetaPlugin`. To see existing plugins, call `list(**params)`, a GET on that path returning `SyncPageCursor[BetaPlugin]`.
2. Add a version with `versions.create(plugin_id, **params)`. It sends POST /v1/organizations/plugins/{plugin_id}/versions and returns a `BetaPluginVersion`. The GET on that path is `versions.list(plugin_id, **params)`, returning `SyncPageCursor[BetaPluginVersion]`. No update or delete method is listed for versions.
3. Look up one version with `versions.retrieve`, which returns a `BetaPluginVersion` from GET /v1/organizations/plugins/{plugin_id}/versions/{version}. Fetch its content with `versions.download`, which returns a `BinaryAPIResponse` from GET /v1/organizations/plugins/{plugin_id}/versions/{version}/content. In both calls `version` comes first and `plugin_id` must be a keyword.
4. Check shares with `shares.list(plugin_id, **params)`, the sole shares method. It calls GET /v1/organizations/plugins/{plugin_id}/shares and returns `SyncPageCursor[BetaPluginShare]`.
5. Maintain the plugin at /v1/organizations/plugins/{plugin_id}. `retrieve(plugin_id, **params)` is a GET and `update(plugin_id, **params)` is a POST, each returning `BetaPlugin`. `delete(plugin_id)` is a DELETE returning `BetaDeletedPlugin`.

```python
plugins = client.beta.organization.plugins
plugin = plugins.create(**plugin_params)
new_version = plugins.versions.create(plugin_id, **version_params)
record = plugins.versions.retrieve(version, plugin_id=plugin_id)
content = plugins.versions.download(version, plugin_id=plugin_id)
shares = plugins.shares.list(plugin_id)
```